# `ANTHROPIC_BASE_URL` and the `ant` CLI: When It Counts and When It Doesn't

`ANTHROPIC_BASE_URL`, like the `--base-url` flag, overrides the host that Anthropic's `ant` command-line tool sends requests to. Developers who route traffic through a proxy or gateway may name it in this variable. Two situations depart from what that description suggests.

**On Claude Platform on AWS, the variable has no effect.** With `ant` 1.42.0 or later configured for AWS (`ant apply` requires a newer release), all commands, `ant apply` among them, travel to the AWS gateway. Neither `ANTHROPIC_BASE_URL` nor `--base-url` is used there. A different gateway URL comes from `ANTHROPIC_AWS_BASE_URL` or `--aws-base-url`. One command stands apart: `ant beta:worker` doesn't read the AWS settings.

**At logout, the variable can receive your tokens.** A profile is the saved login that `ant auth login` creates, and `ant auth logout` deletes the active profile's tokens. Starting with `ant` 2.9.0, logout revokes them too. The revocation goes to the `base_url` saved in the profile, or else to `ANTHROPIC_BASE_URL`, so a proxy or gateway named in the variable is handed the tokens. Removing the variable for that one command prevents this:

```sh
env -u ANTHROPIC_BASE_URL ant auth logout         # active profile's tokens
env -u ANTHROPIC_BASE_URL ant auth logout --all   # deletes every profile
```

PowerShell lacks `env`, so the variable is cleared by assignment:

```powershell
$env:ANTHROPIC_BASE_URL = $null; ant auth logout
```

That assignment isn't limited to a single command. It clears the variable in whichever window runs it, so open a new PowerShell window for the logout and your working session keeps its setting.